# Decision guide: where to start an Experimental MCP extension

An Experimental extension to the Model Context Protocol (MCP) is a prototype. SEP-3392 (Extension Lifecycle, created 2026-09-25) offers two homes for one, and both are available before or after a SEP is drafted.

| | Existing `ext-<area>` repository | New `experimental-ext-<name>` repository |
| - | - | - |
| Who starts it | An Extension Maintainer | Any Maintainer |
| Where the specification goes | `specification/experimental/<name>` | No stage directories are needed, because everything in it is Experimental |
| Route to Beta | A move to `specification/beta/<name>` | A move into an `ext-<area>` repository, under `specification/beta/` |

**Adding to an existing repository.** This route needs Extension Maintainer approval only, meaning a pull request approved by at least one Extension Maintainer (a maintainer listed in `MAINTAINERS.md`) who did not author it. Changes SHOULD be coordinated through the associated group's decision-making process.

**Creating an experimental repository.** Plan for a later relocation. The Beta destination is an existing repository for the area or a new one that the Core Maintainers create. They MAY create it by renaming the experimental repository, which is what they did for `ext-tasks` and `ext-skills`.

**What is identical in both homes.**

- Extension Maintainers MAY merge any change, breaking ones included, with no notice, deprecation or Core Maintainer review. Implementers MUST NOT expect two revisions to be compatible and SHOULD pin to a tag or commit.
- Core Maintainers can archive the extension, or the experimental repository, at any time.
- The extension MUST stay associated with a Working Group or Interest Group and MUST be listed with its current stage on the MCP website's extensions page.
- SEP-2133's licensing, contributor license grant, trademark and antitrust terms apply.